**Q: Where does client-side fallback get configured in Python, on the call or on the client? And how do I see which Claude model replied?**

A: It goes on the client. Pass `BetaRefusalFallbackMiddleware` in the `middleware` list of `Anthropic(...)`, then call `client.beta.messages.create` as usual:

```python
from anthropic import Anthropic, BetaRefusalFallbackMiddleware

client = Anthropic(
    middleware=[
        BetaRefusalFallbackMiddleware([{"model": "claude-opus-4-8", "speed": None}]),
    ],
)

response = client.beta.messages.create(
    model="claude-opus-5-5",
    max_tokens=1024,
    speed="fast",
    messages=[{"role": "user", "content": "Explain how SQL injection is prevented."}],
)
print(response.model)
```

The call starts on Claude Opus 5.5 in fast mode. If that model refuses, the middleware moves the request to Claude Opus 4.8, and `"speed": None` removes `speed` so the retry runs at standard speed. Read `response.model` to learn which of the two served the answer.